**Which service accounts are members of this workspace?**

Starting from a workspace, the Claude API shows its service account members through `GET /v1/organizations/workspaces/{workspace_id}/service_accounts`, the endpoint named List Service Account Workspace Members. Making a service account a member of that workspace is a `POST` to the same URL, named Create Service Account Workspace Member. An Admin API key cannot authenticate either request. The caller needs an `org:admin`-scoped OAuth access token, from `ant auth login --scope org:admin` or a workload identity federation rule.